**PAR call to `auth.claude.com` returns `invalid_request`. What should I check?**

Check for a required parameter that's absent or has a bad value. The pushed authorization request (PAR) endpoint and the token endpoint of Claude Platform OAuth (beta) report errors as a JSON body with two fields, `error` and `error_description`, so read both.

Typical causes of `invalid_request` at these endpoints include:

- You left out `state`.
- You left out the PKCE challenge. PKCE with `S256` is required on every authorization request.
- The `user_profile_id` you sent doesn't identify an active user profile in your own organization.

Those are examples, and any other missing or invalid required parameter produces the same error.